How much of the bill goes to fresh input, how much to cached input, and how much to output? A developer maintaining a homework-help bot on the Claude API wants a separate price for each, and has started writing a lookup table by hand to pair spending rows with token counts.

The table is unnecessary. When `GET /v1/organizations/analytics/cost` in the Usage and Cost Analytics API is grouped by `token_type`, each value of `token_type` is the name of the matching field in the `GET /v1/organizations/analytics/usage` response. Usage rows contain fields such as `uncached_input_tokens`, `cache_read_input_tokens` and `output_tokens`, so the cost row itself says which count to divide by.

```
GET /v1/organizations/analytics/cost?group_by[]=model&group_by[]=service_tier&group_by[]=token_type
```

Date parameters are omitted above. The developer reads `/usage` over the same range, grouped by `model` and `service_tier`, and divides each cost amount (cents) by the field that `token_type` names.